**Self-test: containers and files in Agent Skills conversations**

These questions concern Agent Skills in the Claude Messages API with the Python SDK. Skills are folders of instructions, scripts and resources, and they run in a code execution container. Assume `response1` came from a request that used the `xlsx` Skill to build a dataset.

**Questions**

1. Where in `response1` are the container's identifier and its expiry time?
2. The user asks which month performed best. How does the next request reach the same container?
3. Must the tool result blocks from `response1` be repeated in the history for that follow-up?
4. Which calls report a generated file's size, enumerate stored files, and remove one?

**Answers**

1. Both are on the response's `container` object, as `id` and the `expires_at` timestamp.

2. It places the earlier ID next to the Skills and declares the code execution tool again:

```python
response2 = client.messages.create(
    model="claude-opus-5-6",
    max_tokens=4096,
    container={
        "id": response1.container.id,
        "skills": [{"type": "anthropic", "skill_id": "xlsx", "version": "latest"}],
    },
    messages=messages,
    tools=[{"type": "code_execution_20250825", "name": "code_execution"}],
)
```

3. No. The execution state travels with `container.id`, so the assistant turn in `messages` can hold only text, made by joining `block.text` for every block in `response1.content` whose `block.type == "text"`. A response that stopped with `pause_turn`, which marks a paused long-running operation, is a different case and is passed back as-is.

4. All three belong to the Files API. `client.files.retrieve_metadata(file_id=file_id)` returns `size_bytes` along with `filename`. Looping over `client.files.list()` yields all files with `filename` and `created_at`. `client.files.delete(file_id=file_id)` deletes one file.